**Security questionnaire: network controls in Claude Tag**

The answers below describe domain entries in the Claude Tag API, a beta available to Claude Enterprise organizations only. A domain entry belongs to a Claude Tag Bundle and either allows or blocks Claude's requests to the hosts it names.

**1. Which component enforces the entries?**
Agent Proxy, the network layer of Claude Tag. Entries depend on it entirely.

**2. Does enforcement extend to self-hosted environments?**
It can't be assumed. An environment is the sandbox where Claude works, and a self-hosted one might bypass Agent Proxy. Traffic that avoids the proxy isn't evaluated against allow or block entries.

**3. Which API key can loosen the controls?**
An Enterprise Admin API key that has the `write:claude_tag` scope. Its holder can allow additional hosts and can delete block entries. Authorship gives no protection: a block added by another administrator can be deleted too. Read-only entries are the exception. The number of people holding such a key should stay small. Reading entries needs only `read:claude_tag`.

**4. Is deleting an allow entry always a tightening step?**
No. Deleting either kind of entry can widen Claude's access. An allow entry limited to `GET`, `HEAD` and `OPTIONS` causes Agent Proxy to refuse unmatched requests to its host. After deletion, the remaining entries, credentials and environment settle the question, and the environment might accept requests that the entry had been stopping. Review the environment's network access setting first.

**5. How long is the window between a change and its effect?**
About a minute at most. The change reaches Slack threads that are already open as well as those started later, so tasks that Claude has under way are affected.